A platform engineer named Darnell is setting up Claude to handle issue requests in his company's repositories. His team prefers to grant only what a tool uses, so he searches the install screen for checkboxes to turn off permissions such as Discussions. There are none.

Installing the official Claude GitHub App means accepting its full permission set, because GitHub doesn't let anyone accept a subset. When an organization requires only the permissions that the Claude Code GitHub Action uses, the alternative is to create a custom GitHub App with Contents, Issues, and Pull requests. The setup guide in the `anthropics/claude-code-action` repository describes the steps.

Darnell should check one limit first. A custom app covers only the Claude Code GitHub Action. If his teams also want Code Review, which reviews pull requests automatically, or web auto-fix, those features still require the official app.